**Will one credential work on every Claude Compliance API endpoint?**

*I was planning to use our Console Admin API key for the whole integration.*

That plan won't cover everything, because a credential's type and scopes decide what it reaches. The rules differ by endpoint group:

- The Activity Feed (`GET /v1/compliance/activities`) accepts any key with the `read:compliance_activities` scope.
- The Safety Case endpoints accept some Compliance Access Keys and Console Admin API keys.
- Reading a flagged message takes an access token instead of a key.
- All remaining endpoints require a Compliance Access Key that carries the relevant scope.

So an Admin API key can't call that last group, and no key of either type replaces the access token for flagged messages.